The notebook `distill_documents_into_knowledge_wiki.ipynb` has a special standing in the knowledge-wiki quickstart, the Claude Managed Agents example in `anthropics/claude-quickstarts` that builds an M&A data room into a knowledge wiki. According to the quickstart's `CLAUDE.md`, this notebook is the source of truth, and it is edited directly.